**Q: Our staff log in through Okta and have no Google accounts. I assumed we'd have to create Google identities for all of them before Claude Desktop could reach Vertex. True?**

No, you can skip provisioning Google identities. Claude Desktop on 3P offers in-app Workforce Identity sign-in, configured with the `inferenceVertexWorkforce*` keys, for users who authenticate with a third-party identity provider (IdP) such as Entra ID, Okta or Ping. People sign in with their corporate identity inside the app. The app runs PKCE against your IdP and then exchanges the resulting ID token at Google STS to reach Google Cloud's Agent Platform (formerly Vertex AI). Devices need no preparation, and Cloud Audit Logs still attribute activity per user, shown as a workforce-pool principal.